**Decision Guide: Which dd-checklist Workstream Holds This Question?**

The dd-checklist skill in Anthropic's anthropics/financial-services repository (private-equity plugin) divides due diligence into seven workstreams: Financial, Commercial, Legal, Operational, HR / People, IT / Technology and Environmental / ESG. This guide places questions in the last five.

**Is it about the entity, its agreements or its disputes?** Legal covers corporate structure and org chart, material contracts (customer, supplier, partnership), litigation history and pending claims, IP portfolio and protection, regulatory compliance, and employment agreements and non-competes.

**Is it about how the business runs?** Operational covers management team assessment, organizational structure and key person risk, IT systems and infrastructure, supply chain and vendor dependencies, facilities and real estate, and insurance coverage.

**Is it about the workforce?** HR / People covers org chart and headcount trends, compensation benchmarking, benefits and pension obligations, key employee retention risk, culture assessment, and union/labor agreements.

**Is it about the technology of a tech-enabled business?** IT / Technology applies to such businesses. It covers technology stack and architecture, technical debt assessment, cybersecurity posture, data privacy compliance (GDPR, CCPA, SOC2), product roadmap and R&D spend, and scalability assessment.

**Is it environmental, social or governance related?** Environmental / ESG, used where applicable, covers environmental liabilities, regulatory compliance history, and ESG risks and opportunities.

Several topics appear in more than one list. The org chart is named under both Legal and HR / People. IT systems and infrastructure belong to Operational, whereas the technology stack belongs to IT / Technology. Key person risk is an Operational item, and key employee retention risk is an HR / People item.